**`claude update` on the stable release channel**

On Claude Code's stable release channel, `claude update` doesn't move the installation past the newest stable release. That release can still be below the minimum version that a model or an organization requires, leaving the `claude_code_version_too_old` error in place. Move to the latest channel and run the update again:

```text
claude update
```

If the organization pins the channel or the version through managed settings, ask an admin to change it.